Credential precedence is the Anthropic C# SDK's rule for which credential source wins when the client authenticates to the Claude API. There are several possible sources: besides a value given through `ApiKey` or `AuthToken`, the client can find a credential from a CLI sign-in or from Workload Identity Federation. Setting those two properties is therefore optional, but some credential is required, and a client that has none gets a 401 error from the API.